# Field reference: logging web fetch activity from Messages API responses

When Claude uses the web fetch tool to retrieve a page, the Messages API response records the call, the result, any citations and a count. This reference maps common logging needs to fields.

| To record | Read |
|---|---|
| The URL Claude asked for | `input.url` on the `server_tool_use` block with `name` `"web_fetch"` |
| Which result belongs to which call | `tool_use_id` on `web_fetch_tool_result`, equal to the call's `id` |
| The URL fetched and when | `url` and `retrieved_at` in the `web_fetch_result` content |
| The page title and text | `title` and `source` on the nested `document` block |
| The passages Claude cited | `citations` on text blocks |
| The number of fetches | `usage.server_tool_use.web_fetch_requests` |

The result block comes after the call block. For a text page, the document's `source` has type `text` and `media_type` `text/plain`.

Citation entries appear only when the tool definition sets `"citations": {"enabled": true}`. An entry for a fetched text document looks like this:

```json
{
  "type": "char_location",
  "document_index": 0,
  "document_title": "Article Title",
  "start_char_index": 1234,
  "end_char_index": 1456,
  "cited_text": "Artificial intelligence is poised to revolutionize healthcare delivery..."
}
```

The fetch count sits in the same `usage` object as the token counts, so one read captures all three numbers:

```json
"usage": {
  "input_tokens": 25039,
  "output_tokens": 931,
  "server_tool_use": {
    "web_fetch_requests": 1
  }
}
```

Here a single fetch was made, in a request that used 25039 input tokens and 931 output tokens.